Less than 10% of the cost, with adaptations in under a second: those are the figures Netomi CEO Puneet Mehta gave for adapting a brand's digital experience, where the cost comparison is against running the full website through a frontier model live. He credited the result to three Netomi technologies working in combination. They are the stream-based agentic runtime, which follows the visit as it unfolds; the digital world model, a structured graph of the brand; and primed reasoning, which does much of the reasoning beforehand.